The description of `tres-rollup-review`, a skill in the TRES Finance plugin for Claude Code, lists the user requests that are meant to trigger it. They include "review this rollup rule", "what would this rollup rule actually match", "preview the rollup impact", "how many transactions would this rule catch", "validate my rollup rule" and "check my pending rollup rules". These phrases fit the skill's job, which is to compute the exact sub-transaction impact of a TRES Finance rollup rule and flag problems with it.